**Carrying knowledge from one agent session to the next**

Every Claude Managed Agents session begins from nothing unless something persists text between runs. The `cma-primitives.md` file in Anthropic's launch-your-agent repository names the memory store as that mechanism: a set of text documents scoped to the workspace and kept across sessions. A developer supplies two fields when making one, `name` and `description`, and the agent gets to see the second of these. To seed it, the developer calls `memories.create` with `path` plus `content`. An ID beginning `memstore_…` identifies the resulting store.